A freelance web consultant has taken on a client who sells enamel pins on Big Cartel. The client asked for a review of the whole storefront and wants the findings in order of priority, each with a reason behind it.

The `audit-big-cartel-store` skill fits that request. It belongs to BigCartel Sales & CRO Skills - Automations.app, a plugin in the Claude marketplace. The skill takes a Big Cartel shop URL and audits it for sales and conversion friction, the obstacles that keep a visitor from completing a purchase. The audit covers five parts of the shop: home, collection, product, cart and the public checkout entry. Its output is a ranked, evidence-backed action list, so the consultant gets both the ordering and the supporting evidence that the client wanted. The consultant starts by supplying the pin shop's URL.